Switching a first-party Claude API request from an array of fallbacks to the `"default"` value may require a new beta. The array form works with either `server-side-fallback-2026-06-01` or `server-side-fallback-2026-07-01`, but only the second is listed for `"default"`. A codebase that uses both forms can standardize on `server-side-fallback-2026-07-01`. The setting is server-side `fallbacks`, a beta that has been confirmed on the Claude API and on no other platform.